**How to handle a refused credential change on a Claude Tag Bundle**

You tried to add or update a credential on a Bundle with the Claude Tag API, which is in beta for Claude Enterprise organizations, and received status `400`. Two different obstacles can produce that result: the Bundle's attachment or the organization's encryption setup.

1. Read `error.details.error_code` from the response.

2. If it is `bundle_attachment_not_supported`, the Bundle has an attachment that this API can't edit. One form of the message gives examples: the organization, an environment, a member's account, a project, a member's one-to-one chat with Claude, or an Enterprise Grid as a whole. The other form is shorter:

   ```text
   bundle_id: the bundle has an attachment this API doesn't support editing; its {plugins or credentials} are edited in claude.ai
   ```

   Braces mark the part that varies. Make the change in claude.ai. Don't probe with a request that changes nothing, because the API refuses that as well. If your goal is to remove a credential, the API can still delete this Bundle's credentials.

3. If it is `cmek_operation_unsupported`, the organization uses customer-managed encryption keys (CMEK). The message can read:

   ```text
   this API stores no {credential or domain} for an organization that uses customer-managed encryption keys
   ```

   Such an organization can't add or update credentials or domain entries through this API, and it can't add repositories or plugins either. Ask your Anthropic account team what your organization can change.

4. If the code is one you don't recognize, handle the failure by its HTTP status.